A regular-expression generator built on Claude produced a broken pattern for one test prompt, and then a working one when the eval script ran that prompt again. Two teammates read the results differently because nobody had decided which try counts.

Any eval runner that can re-run failed cases needs explicit case-retry semantics: a stated rule for which attempt's grade, transcript and usage land in the results. The default is strict per-attempt scoring. Under it, the regex prompt that passed only on retry is a fail. The team may choose another rule, but as a deliberate decision rather than a side effect of how the script happens to overwrite rows.

Whichever rule applies to the grade, every attempt is counted in cost, so both the broken pattern and the working one appear in the spend.